Working safely with Claude Cowork, validating skills for plugins, and passing what you have built to your team are taught side by side on Claude Academy. The safety best practices come first, validation second and team sharing third, each as a separate lesson. In the course "Introduction to Claude Cowork", a learner finds all three under the heading "Sharing and safety in Claude Cowork".